**`#run_until_finished` in the Anthropic Ruby SDK tool runner**

`#run_until_finished` is a method of the auto-looping tool runner, a beta helper in the Anthropic Ruby SDK created with `client.beta.messages.tool_runner`. It lets the conversation finish and returns all messages at once, so you can process them together. The method can come after manual steps. Below, `#next_message` fetches one message, `#feed_messages` injects a user message into the conversation, and `#run_until_finished` completes the run.

```ruby
first_msg = runner.next_message
runner.feed_messages({role: :user, content: "Be more confident"})
all_messages = runner.run_until_finished
```